# Decision guide: which HR skill to use in Claude Cowork

Claude Cowork offers a Human Resources plugin for people operations, covering recruiting, onboarding, performance reviews, compensation analysis and policy guidance. It ships with ready-made skills, each run by a slash name. You can also have Claude build a skill of your own from your company's documents. The choice depends on the job.

**You want a structure for a performance review.** Use `/performance-review` from the plugin. It lays out a review and supplies templates for a self-assessment, a manager review and calibration prep, and it is meant as a starting point.

**Your question is about the shape of the organization.** Use `/org-planning`, also from the plugin. Its subjects are headcount planning, org design and team structure optimization.

**Every manager must score against your own framework.** Build a custom `/manager-review` skill from a working folder that holds your framework, rating definitions and review template. When you ask for it, tell Claude that the skill should "quote our rating definitions verbatim and never invent criteria that aren't in the framework." That instruction anchors the skill to the document in the folder, so that calibration, the stage where reviews are compared, puts like beside like.

**The plugin isn't available to you.** If an admin manages plugins in your organization and the Human Resources plugin hasn't been made available yet, go straight to the custom skill. The plugin is optional for that task, and the prompt that builds `/manager-review` works without it.

| Need | Skill | Where it comes from |
|---|---|---|
| Review structure and templates | `/performance-review` | Human Resources plugin |
| Headcount, org design, team structure | `/org-planning` | Human Resources plugin |
| Reviews against your own rating definitions | `/manager-review` | Built by Claude from your folder |